**I don't have the session ID handy, only a rough idea of when it ran and which agent it was. Can I still find it?**

Yes. Go to the Sessions page in the Claude Console at `platform.claude.com/sessions`. It lists every Claude Managed Agents (beta) session in the workspace, and each entry shows the status, agent, token usage, cost, creator, and creation time. The agent and creation time should be enough to pick yours out of the list.

Selecting a session opens it in the session viewer, where you can inspect what the agent did without writing code. Check your role first: the session viewer is accessible only to Developers and Admins.